**Is schema-level file input part of MCP yet?**

Declaring a file input directly in a schema, and delivering the file in a defined wire format, is planned work for the Model Context Protocol (MCP) rather than accepted specification. The mechanism is meant to stay minimal and sit at the schema level. The MCP File Uploads Working Group is responsible for it and builds on proposal SEP-2356, "Declarative file inputs", which was still marked Draft in the charter as revised on 2026-10-21.